A market research startup runs long jobs that gather material on competitors over many steps and then assemble a report. Most steps are routine, but a bad initial approach ruins the whole run. Paying top-tier rates for every token feels wasteful, and the cheaper model alone plans less well than the team wants.

This workload matches what the advisor tool on Claude Platform is meant for: long-horizon agentic jobs, such as coding agents, computer use and multistep research pipelines, where most turns are mechanical and an excellent plan is crucial. A faster executor model does the work and consults a higher-intelligence advisor model for guidance. Quality comes close to what the advisor would reach alone, while most tokens are generated at the executor's rates.

The tool is in beta. The team sends the beta header `advisor-tool-2026-03-01` and adds a tool of type `advisor_20260301` to the Messages API request's `tools`.